@quickdesign/cli v0.3 is a completed milestone on the README roadmap of the QuickDesign command-line interface. It introduced the `init` bootstrap, which runs a doctor check, installs the bundled Claude Code skill and logs in. The same version added `video subtitle` for auto-subtitles and karaoke, handling of refresh tokens, and a fix for Chrome PNA in the browser-OAuth login together with a parallel terminal-paste fallback.

```bash
quickdesign init
```